**A name change asks for no DNS record, a redirect change might**

Changing a live Linked billing app's name or logo never brings a request for domain proof, whereas touching its homepage or a redirect URI can. After that kind of edit, the Claude Console lists each uncovered domain of the app, including ones left unchanged. Local redirect URIs such as those on `localhost` escape the inspection, yet editing one starts a review. The dialog step is **Prove your domain**. This describes Claude Platform OAuth (beta) for organizations without invoiced billing.